Showing how economic factors affect the nature, amount, timing and uncertainty of revenue is the purpose of splitting revenue into categories, a practice known as revenue disaggregation. ASC 606 is the accounting standard that requires it, as noted in the income statement presentation considerations of the financial-statements skill, which belongs to the finance plugin that Anthropic maintains in anthropics/knowledge-work-plugins.